**The reserved server name `anthropic-skills`**

`anthropic-skills` is a name that Claude Code reserves for skills synced from claude.ai. If an MCP server is configured under that name, the prompts it exposes don't appear as commands. The server's tools are not affected and still work. To have its prompts listed, rename the server in your MCP configuration.